**Alert when someone switches off Security posture?**

*A teammate says we can write a SIEM detection rule over the Compliance API Activity Feed that fires whenever the Security posture page gets turned off. True?*

You can't count on it. The Activity Feed does not record each time the Security posture page is turned off or on, so a detection rule should not be relied on to detect it. If such a rule stays silent, that tells you nothing certain about whether the page was toggled.

What the `org_security_control_attestation_updated` activity records is changes to attestations: someone recorded, changed, saved again or cleared one, or it ended automatically. Rules in your security information and event management (SIEM) system can be built on those, keeping in mind that the feed can, rarely, miss a change of any kind.